**KnowBe4 Agent Risk Manager and the Claude Compliance API**

KnowBe4 Agent Risk Manager uses Anthropic's Claude Compliance API to inventory AI agents and Claude usage and to map activity back to its human, system, or agent source. It detects risks such as prompt injection, sensitive information disclosure, excessive agency, and unbounded consumption, and there is no on-device software to deploy. General availability of the integration is planned for November 2026. The Compliance API itself is available to Claude Enterprise plans and Claude Platform customers.